**I'm new to Claude Code in the Claude Desktop app. Any quicker way to grab a code block than dragging across it? And can I tidy up my project list?**

Claude Desktop v1.11187.4 (2026-06-05) added tools for both. In Claude Code transcripts, a triple-click selects a whole code block, and the right-click menu gained actions to copy either a code block or a piece of inline code. For the project list in the Claude Code sidebar, that release let you drag projects to reorder them or sort them A→Z. The same version also added math rendering to Claude Code transcripts, covering both inline expressions and block expressions.